A newly hired seller asks what a good automated Monday briefing from marketing would actually contain. Adam Ward's digest at Anthropic, built with Claude Code, offers a concrete answer. As Ward described it on August 24, 2026, field marketing runs it for all of sales, and every Monday morning account executives across several Anthropic sales segments open Slack to a direct message. It lists:

- three priority actions for the week
- field events for their accounts
- contacts who have already registered for upcoming webinars
- relevant marketing content to share
- other follow-up suggestions

Each message is composed from the recipient's own account list, so no two messages are alike. Ward expanded it to every team he supports after initial runs with a single test team.